**Version Drift Guidance in the Zoom plugin**

"Version Drift Guidance" is a troubleshooting document in the Zoom plugin, a partner-built Claude plugin in Anthropic's knowledge-work-plugins GitHub repository. It covers the Zoom Meeting SDK React Native wrapper and is stored at `partner-built/zoom-plugin/skills/meeting-sdk/react-native/troubleshooting/version-drift.md`. The document gives its own reason for existing: the wrapper and the native SDKs evolve between versions. It contains a short list of things to reconfirm and re-test, followed by a five-step upgrade checklist.